A marketing coordinator at a wealth firm is about to send a major brochure to print and wonders how current the rules are behind the review her advisors ran with Claude. The compliance skill in Anthropic's Claude for Financial Advisors plugin has a reference file, the SEC Compliance Checklist for Client-Facing Content, stored at `skills/compliance/references/sec-compliance-checklist.md` in the GitHub repository anthropics/claude-for-financial-advisors. The file describes itself as a snapshot of the rules as of July 2026. Because it is fixed at that date, it tells readers to verify high-stakes reviews against current SEC guidance, and it names two places to look: the Marketing Rule FAQ on sec.gov and the Risk Alerts of the Division of Examinations. For a brochure of this weight, she would compare the checklist's points with both before approving the print run.